**Claude skill folder structure**

A Claude skill folder, as laid out in Anthropic's "The Complete Guide to Building Skills for Claude," holds one required file and three optional directories. SKILL.md is the main skill file and must be present. The optional directories are scripts/ for executable code, references/ for documentation, and assets/ for templates and similar files.

```
your-skill-name/
├── SKILL.md              # Required - main skill file
├── scripts/              # Optional - executable code
├── references/           # Optional - documentation
└── assets/               # Optional - templates, etc.
```